Clinical-note-extract, a skill in the healthcare plugin of Anthropic's anthropics/healthcare repository, calls itself an "extraction primitive", a base layer that other clinical tasks build on. It names five tasks that sit on it: care-gap reasoning, adverse-event detection, trial-eligibility screening, prior-authorization evidence assembly and registry abstraction. The skill's own job is extracting structured, span-cited values from clinical notes.